**Q: Raw JSON for a tool spelled out inside a system message? I'm not using an SDK.**

With the `inline-tools-2026-09-15` beta header on the Claude Messages API, there are three levels of nesting. The outer block has type `tool_addition`. Its `tool` object has type `tool_definition`. The tool itself sits under that object's `definition` key, written like an entry of `tools`.

```json
{
  "role": "system",
  "content": [
    {
      "type": "tool_addition",
      "tool": {
        "type": "tool_definition",
        "definition": {
          "name": "db_query",
          "description": "Run a read-only SQL query against the analytics database.",
          "input_schema": {
            "type": "object",
            "properties": { "sql": { "type": "string" } },
            "required": ["sql"]
          }
        }
      }
    }
  ]
}
```

Append this message to `messages` at the point where `db_query` should become callable. The feature is in beta, on models that support mid-conversation system messages, such as `claude-opus-5-6`.